Data residency has stable status on three platforms: the Claude API, Claude Platform on AWS and Claude Models on Google Cloud (Anthropic managed). The feature manages where model inference runs and where data is stored. It is eligible for zero data retention (ZDR), with the caveat that restrictions apply to Covered Models.